**My script counts disconnected chat sync sources per provider, and every one lands in "unspecified". I assumed the Compliance API would say `github` or `slack` there. Is it a bug?**

No, that is the defined behavior. In the Claude Compliance API activity feed (`GET /v1/compliance/activities`), a `claude_chat_sync_source_deleted` activity records that a sync source, a connection that syncs external content into Claude chats, was disconnected. Its `provider` field is always `unspecified` for deletion events, so it never tells you which provider backed the source. What the activity does give you is `claude_chat_sync_source_id`, the tagged ID of the deleted source. A `claude_chat_sync_source_created` activity carries a field of the same name along with the provider name, so look for the provider there.